`strictPluginOnlyCustomization` is the Claude Code setting behind the plugin-servers-only pattern for MCP, in which users can't add servers through `~/.claude.json` or `.mcp.json`. The MCP restriction is active when the value is `true` or when the list includes `mcp`. Under either value, a user who runs `claude mcp add` gets this failure:

```
Cannot add MCP server: your organization's managed settings allow only MCP servers that plugins provide
```